**The Create Workspace response has three different "geo" fields under `data_residency`. How do they differ, and can I move my workspace's storage later?**

In the `BetaWorkspace` object returned by the Claude API's `POST /v1/organizations/workspaces`, two of the fields concern inference and one concerns storage.

- `allowed_inference_geos` gives the permitted inference geos. It is either an array drawn from `"global"` and `"us"`, or the string `"unrestricted"`, which allows every geo.
- `default_inference_geo` is `"global"` or `"us"`, and it is applied when a request omits the inference geo parameter.
- `workspace_geo` is the geographic region where workspace data is stored, and its value is `"us"`.

Storage can't be moved afterward, because `workspace_geo` is immutable once the Workspace has been created.